**Q: So when my teammates mention @claude on a PR, they get a nice comment showing progress as it works. My new automated workflow with Claude Code Action posts nothing like that, though. Did I break something?**

Nothing is broken. Claude Code Action creates tracking comments with progress indicators in interactive mode, which is the mode used when there is no `prompt` input and the action responds to @claude mentions. A workflow with a `prompt` runs in automation mode, and in v1 that mode intentionally does not create tracking comments by default, to reduce noise in automated workflows. If you need progress tracking, set the `track_progress: true` input:

```yaml
- uses: anthropics/claude-code-action@v1
  with:
    prompt: "Review this PR for performance issues"
    track_progress: true
    anthropic_api_key: ${{ secrets.ANTHROPIC_API_KEY }}
```